**Pre-mortem: five ways a user profile replacement could fail**

A team plans to give a continuing end customer a new Claude Platform user profile after an erasure request. The old `uprof_` profile is attached to a workspace. Before starting, the team imagines what could go wrong and writes the preventive step for each case.

1. **The old profile is deleted while requests still carry its ID.** Create the new profile and switch the customer's requests to the new ID first. If the customer is offered zero data retention (ZDR), review Anthropic's rules for replacing a user profile before anything else.

2. **The plan assumes that the old workspace can be reused.** A workspace's attached user profile can't be changed, and files and other data don't move between workspaces. Set up a new workspace for the new profile and move the requests to it before touching the old one.

3. **The delete is refused with a `400`.** One or more workspaces with the old profile attached are still active. Archive all of them, through the Admin API (which needs admin access) or the Claude Console. Archiving can't be undone, and it ends all requests through the workspace.

4. **Batch output is stranded.** Archiving leaves files and message batch results in place but removes the ability to download or delete them. Retrieve what is still needed and delete what has to be erased ahead of the archive step.

5. **The final call goes through the archived workspace.** That workspace no longer carries requests. Send `DELETE /v1/user_profiles/{id}` through a workspace that isn't archived.